At a kitchen table, two siblings are sketching a business that helps landscapers write quotes. They need a model inside their app, help writing the software, and perhaps agents later on, and they aren't sure which Anthropic offering matches which need.

The Claude Startups page presents three Claude products for startups. The Claude API fits the first need: it lets a company add Claude models with a single integration. Claude Code fits the second: a developer describes what they need, and Claude Code works across their code to build, debug, and ship it. Claude Managed Agents fits the third, letting a startup create its own production agents with MCP, code execution, and tool use. Claude Startups itself is Anthropic's program for early-stage founders building on Claude.